**Q: I assumed pasting the server URL into Claude was the whole setup. Why am I being sent to a login page?**

That step is normal, because most remote MCP (Model Context Protocol) servers require authentication to secure access to their resources. The method depends on the server's implementation and commonly involves OAuth, API keys or username/password combinations. When you add a Custom Connector, Claude's link to a remote server, the prompts may redirect you to a third-party authentication provider or display a form within Claude. Once authentication is complete, Claude establishes a secure connection to the server. Review the permissions requested along the way, and be cautious about granting access to sensitive data or systems.